In Anthropic's anthropics/claude-for-legal repository, the `ip-legal` plugin's `clearance` skill directs Claude to walk the likelihood-of-confusion factors used by the applicable circuit: du Pont, Polaroid, Sleekcraft or another set. Each factor gets flagged, and no conclusion is drawn. The skill never concludes "not confusingly similar." When Claude is uncertain, the instruction is to flag the issue and leave the decision to the attorney.